A lawyer has just become the first in-house counsel at a small software company, and nobody has ever written down how to check a feature before it ships. She wants a starting structure rather than a blank page.

The Product Counsel plugin (`product-legal`, in Anthropic's GitHub repository anthropics/claude-for-legal) supplies one. Its launch-review skill includes a reference titled the Eight-Category Launch Review Framework, kept at `product-legal/skills/launch-review/references/seven-category-framework.md`. The filename says seven, but the document inside lays out eight categories.

The framework is the default for a team that doesn't have its own, and it is adapted from internal product-legal practice. Each category has two parts: a key question to ask about the launch, and an auto-skip condition that says when the category can be passed over. Under third-party interactions, for example, the question is "New vendor, partner, or integration?" and the skip condition is "No new external parties."